`warnings: no-plausibility-band` is the marker that the `/legal-clinic:deadlines` skill in Anthropic's Claude for Law School Clinics plugin attaches when the Illinois plausibility-bands file has not been completed. A plausibility band is a typical time range for a deadline type. Until a supervisor fills in `legal-clinic/references/plausibility-bands/IL.md`, every entry that the skill accepts carries this marker:

```
warnings: no-plausibility-band
```

During that time the plausibility check is effectively off.